A developer at a tutoring startup has already built several Zoom features with OAuth and assumes she can reuse the same sign-in approach when she starts calling Scribe, the product covered by the Zoom AI Services API. That assumption deserves a check before she writes code.

According to the AI Services reference in the Zoom plugin, a partner-built Claude plugin in Anthropic's knowledge-work-plugins repository, authentication for this API uses a Build-platform JWT (a JSON Web Token). The reference states that this "differs from the standard OAuth-centric paths in most REST API product areas." Her earlier OAuth habits therefore don't describe how these endpoints authenticate. For the specifics, the reference links to `authentication.md`, which sits beside it in the plugin's `skills/rest-api/references/` folder.